A help desk trainer is writing a short guide for staff. She needs to explain why the new assistant asks to change their files, which name to look for in Office, and which button opens it.

Claude for Microsoft 365, an Office add-in in early access in Claude for Government, is installed by a manifest, a small XML file that an administrator deploys. The manifest installs Claude in Excel, Word, and PowerPoint. It asks Office for permission to read and change the open document, and that permission is how Claude edits the file a user is working in.

Her guide should mention two names. The Microsoft 365 admin center and Office list the add-in as **Claude for Government**. The button on the ribbon carries the shorter label **Claude**.